A budgeted session in the Claude Managed Agents beta can finish with a list cost a fraction higher than its cap. This follows from when the check happens: the platform enforces the limit between one model request and the next, so the request that crosses the line is allowed to complete. A session capped at $5, written as the cents string `"500"`, may therefore end a little over $5. The limit in question is `max_list_cost` in the session's `budget` object.